**Q: Fresh Claude Code install, nothing configured. When Claude hands work to a subagent, does it block or run alongside me?**

It runs alongside you. With nothing configured, a subagent that Claude spawns from your main conversation starts in the background, meaning it works concurrently while you continue. The `web-fetch` subagent is excluded from that default.

Skills are a separate case. For a skill with `context: fork`, Claude Code follows its own rules for running skills in a subagent instead of this default. That holds whether fork mode is on or off, so changing the fork mode setting doesn't change which rules such a skill follows.